**I'm fairly new to Anthropic's Compliance API, and the activities I'm looking at show an ID where I was hoping to see a name. How do I find out which name goes with it?**

Use a Compliance Access Key that has the `read:compliance_user_data` scope. Anthropic's Claude changelog gives that combination as the way to look up a name from the ID on an activity in the Compliance API. Two things matter here: the credential is a Compliance Access Key, and the scope on it is this exact string:

```
read:compliance_user_data
```

Before attempting the lookup, check that the Compliance Access Key you are using carries that scope.